The type `compact_20260112` does not count among the context editing strategies of the Claude API. It is part of compaction, a separate feature that summarizes and that has its own beta, `compact-2026-01-12`. Context editing, which removes stale content without replacing it, uses the beta `context-management-2025-06-27` and has two strategies.

| Feature | Beta | Types |
|---|---|---|
| Compaction | `compact-2026-01-12` | `compact_20260112` |
| Context editing | `context-management-2025-06-27` | `clear_tool_uses_20250919`, `clear_thinking_20251015` |